# Handoff Note: Taking Over Our Claude Scheduling Agent

Priya, here is what the scheduling agent relies on from Claude's thinking with tool use.

**Calling tools.** We set `tool_choice` to `auto` so that Claude can think before it acts, and the prompt says when to call `book_room`. `auto` and `none` both work under adaptive thinking and under the deprecated extended thinking. For a guaranteed input or answer shape, use strict tool use or structured outputs.

**Returning results.** The tool runner sends thinking blocks back for us. If you replace it, each follow-up request needs the user's question, then the complete assistant message (any `thinking` block with its `signature`, even when `"thinking": ""`, plus the `tool_use` block with `id`, `name`, and `input`), then a user message whose `tool_result` has a `tool_use_id` matching that `id`.

**Changing models.** We run `claude-sonnet-5-6`. The other supported IDs are:

- Sonnet: `claude-sonnet-5-5`, `claude-sonnet-5`, `claude-sonnet-4-6`
- Haiku: `claude-haiku-5-5`, `claude-haiku-4-5-20251001`
- Opus: `claude-opus-5-6`, `claude-opus-5-5`, `claude-opus-5`, `claude-opus-4-8`, `claude-opus-4-7`, `claude-opus-4-6`, `claude-opus-4-5-20251101`
- Fable: `claude-fable-5-2`, `claude-fable-5-1`, `claude-fable-5`
- Mythos: `claude-mythos-5-2`, `claude-mythos-5-1`, `claude-mythos-5`, `claude-mythos-preview`

**Changing platforms.** We call the Claude API directly. The feature is equally stable on Microsoft Foundry, Claude Platform on AWS, Amazon Bedrock (bedrock-runtime included), and Claude Models on Google Cloud, whether Anthropic managed or Google managed. It is eligible for zero data retention (ZDR), subject to restrictions on Covered Models.